"Requires usage credits" is a label that Claude Code's `/model` picker can show on the Fable row. Fable models are the most capable models in Claude Code, suited to tasks larger than a single sitting. The label means that Fable usage on your account bills to usage credits instead of drawing on the limits included in your plan. Whether this billing applies depends on your plan and seat tier, so the label appears only for accounts where Fable is billed that way.